An estimated 14.8% cost, about $355K, is what a hypothetical 2022-style rate shock does to current holdings in the fictional Miller demo, which labels the result as not a forecast. That stress test sits beside 11.2% annualised volatility with its risk drivers and a closest-model match of Moderate Growth 65/35. For a real client, the demo says, the portfolio analytics and risk platform supplies these three reads, and they enter on the first pass of the `/pre-meeting` document in Anthropic's Claude for Financial Advisors plugin.